The `/build-zoom-bot` skill, one of the slash workflows in the partner-built Zoom plugin for Claude, lists five areas that it covers:

- Bot architecture
- Meeting join strategy
- Real-time media and transcript handling
- Backend orchestration
- Storage, post-processing, and event flow design

Storage, post-processing, and event flow design are grouped as a single area. The plugin is published in Anthropic's `anthropics/knowledge-work-plugins` GitHub repository.